**The 64 KB frontmatter limit in Claude Code**

Frontmatter is the block at the top of a skill, command or agent file. Claude Code 2.1.340 (December 8, 2026) changed skills, commands and agents from a project or plugin so that they do not load if their frontmatter is over 64 KB. The limit concerns the frontmatter at the top of the file. The `/status` command names the file that was affected.